**`prefix_diff.py` only prints diffs, not whole transcripts. Fine to paste its output into a public issue?**

No. The script compares consecutive Claude API request bodies to find edits that break preserved thinking on models such as Claude Fable 5.1, and its attribution lines quote the content that changed. A typical line reproduces prompt text:

```text
system[0] changed at char 53: "... Be concise." -> "... Be concise. Current time: 2026-09-02T15:04:05Z."
```

Lines about removed message blocks quote content too, so the output is not safe to share. For something you can pass around, use the `--json` output of the replay probe `drop_block_probe.py`, which carries no message content, after searching it for part of your API key or token.